The Zoom WebSocket connection URL, as given in the Zoom plugin's WebSocket guide in Anthropic's knowledge-work-plugins repository, takes two query parameters:

```
wss://ws.zoom.us/ws?subscriptionId={SUBSCRIPTION_ID}&access_token={ACCESS_TOKEN}
```

`subscriptionId` holds the developer's WebSocket subscription ID, which comes from Marketplace. `access_token` holds a valid Server-to-Server (S2S) OAuth access token. A client substitutes its own values for both placeholders before it opens the socket.